**`strictPluginOnlyCustomization` and skills-directory plugins**

`strictPluginOnlyCustomization` is a Claude Code managed setting with which an administrator locks customization to plugins. It can be `true` or an array naming one or more kinds of customization to lock. With either value, Claude Code skips plugin folders in `~/.claude/skills/` and in a project's `.claude/skills/`. Locking a single kind is enough to skip the whole plugin, whatever components it contains.

```json
{
  "strictPluginOnlyCustomization": ["mcp"]
}
```